**Checking MCP server entries before sending them**

Code that generates agent definitions for Claude Managed Agents (beta) can validate its Model Context Protocol (MCP) servers up front. Count them: 20 is the ceiling per agent. Compare the names: no two may repeat, and each runs from 1 to 255 characters. Measure every remote endpoint against a 2,048-character maximum. Confirm that the type is `"url"`, since nothing else is accepted, and that none of `type`, `name` or `url` is missing. These checks all apply to the `mcp_servers` array.